**Since I have to upgrade GKE anyway for the self-hosted Claude Managed Agents switch to Agent Sandbox `v1beta1`, I'd like to jump straight to 1.37 and be done. Any reason not to?**

Stay on 1.36 for this step. The target is 1.36.3-gke.1767000 or a later 1.36 version, chosen so that GKE serves both `v1alpha1` and `v1beta1` while you migrate. At 1.37.2-gke.1325000 or later, GKE removes `v1alpha1`, and without the move no sandbox starts.

You may not need an upgrade at all: it applies only to clusters earlier than 1.36.3-gke.1767000. If you do need it and you're coming from 1.35, it's one-way. GKE can't return to 1.35, which is required for rolling back to release 0.16.0 or earlier.